**Scope of the sample Python loop based on "Build an async tool loop"**

The sample Python program for async tools on the Claude Messages API follows the docs tutorial "Build an async tool loop". Async tools let an application answer a slow call with `status: "running"` and send the outcome later. For brevity, the program omits five things:

1. Progress updates.
2. User messages after the first one.
3. Handling of failed requests beyond the SDK's retries.
4. The cases for server tools, the MCP connector and programmatic tool calling.
5. The `thinking` and `fallbacks` parameters.

An application that needs any of these adds the code itself.